Citations from Anthropic's ip-legal plugin are all flagged as unverified unless a research tool is connected, in which case they are checked against a current database; that is how the plugin describes it. Claude Code users grant access by authorizing when a skill asks, while Cowork users go to Settings → Connectors. Doing this ahead of the first clearance is the advice given by the cold-start-interview skill in the claude-for-legal repository.